`BetaManagedAgentsTextBlockTypeText` does not exist in v2 of the Claude API Go SDK (API version `2026-10-21`), and neither does its type, `BetaManagedAgentsTextBlockType`. Both served a required beta field that had one possible value. In a request struct, remove the `Type:` line, because the omitted field marshals as its one value:

```go
anthropic.BetaManagedAgentsTextBlockParam{
	Text: "Hello Claude!",
}
```

For a field of this kind in a response, compare against the string value instead of an enum constant.